**The `/v1/organizations/connectors` endpoints**

Three `GET` endpoints in the beta Claude API read an organization's Connectors:

```
GET /v1/organizations/connectors
GET /v1/organizations/connectors/{connector_id}
GET /v1/organizations/connectors/{connector_id}/rbac_roles
```

List Connectors returns the organization's Connectors, putting the most recently added first. Get Connector retrieves a single one by ID. List Connector RBAC Roles reports what each of the organization's RBAC Roles, the roles that grant permissions, grants for the Connector identified by `connector_id`.